`BetaWebhookEventData` is a union type in the Claude API's beta Webhooks reference. A value of this type is one of 51 event data objects, each describing a different kind of webhook event. The first three members named in its definition are the session types `BetaWebhookSessionCreatedEventData`, `BetaWebhookSessionPendingEventData` and `BetaWebhookSessionRunningEventData`, and 48 more follow them.

```text
BetaWebhookEventData = BetaWebhookSessionCreatedEventData
  or BetaWebhookSessionPendingEventData
  or BetaWebhookSessionRunningEventData
  or 48 more
```